A game studio's level-testing agent runs on self-hosted Claude Managed Agents. After a troublesome upgrade to 0.20.0, the team went back to a 0.17.x release. Everything has been stable for a month, and an engineer proposes resuming the automatic deletion of old session files.

That deletion is idle cleanup, which removes a session's `/workspace` files after the session has been idle for a set time. The studio should leave it off. On release 0.17.x or earlier, idle cleanup can delete files that you still need, so the rule is to wait until you upgrade again. A month of stable running doesn't satisfy that condition.

Meanwhile the off value remains in place: `0` for `dispatcher.retentionDays` in the sandbox values files that set it on Kubernetes, or `CMA_SANDBOX_WORKSPACE_KEEP=0` in `.env` on Docker Compose. The team should watch disk space, because idle sessions keep their files.